On Friday evening, Marek, a systems administrator, usually quits every application and shuts his laptop. This week he also set up a Monday 7am job in Claude Cowork to analyze a billing export, and that export sits in a folder on the laptop's own drive.

His habit conflicts with a requirement of Claude Cowork scheduled tasks, which are tasks that Claude runs at a set time. For a scheduled task to use a folder on your computer, three conditions must hold so that Claude can access the folder:

- The computer is on.
- The computer is awake.
- The Claude desktop app is open.

Before the scheduled time arrives, Marek therefore needs to leave the laptop powered on, keep it from sleeping, and leave the Claude desktop app running.